**Four Zoom repositories used to check Rivet guidance**

Four codebases from Zoom served as the check on one Claude skill's advice about Zoom Rivet: `zoom/rivet-javascript`, `zoom/Rivet-Server-Sample`, `zoom/isv-rivet-starter` and `zoom/rivet-javascript-sample`. Comparing them confirmed lifecycle and architecture patterns and exposed contradictions among samples and docs. The skill validated against them is the Rivet SDK skill (`rivet-sdk`), shipped in the partner-built Zoom plugin within anthropics/knowledge-work-plugins on GitHub.